# Decision Guide: Which Migration Changes Apply to Your Target Claude Model?

The work of upgrading a Claude API integration from an earlier generation depends on the destination model. Find what your code or prompt does today, then check the model threshold.

| Your integration today | Models affected | Action |
| --- | --- | --- |
| Uses extended thinking | Claude 4.6 and later | Switch to adaptive thinking and set thinking depth with effort |
| Sends `budget_tokens` | Claude 4.7 and later | Remove it, because the request returns a 400 error |
| Prefills the last assistant turn | Starting with Claude 4.6 models and Claude Mythos Preview | Replace it with an alternative, because it is no longer supported |
| Urges more thoroughness or more aggressive tool use | Claude 4.6 models | Reduce that guidance |

**If you are moving to a Claude 4.6 model,** three rows apply. Adopt adaptive thinking with effort as the depth control. Drop prefill, the practice of supplying the start of the reply on the final assistant turn. Then reread the prompt for anti-laziness wording, the instructions written to make previous models work harder. Claude 4.6 models take more initiative than their predecessors and might overtrigger on it.

**If you are moving to Claude 4.7 or later,** the extended thinking budget parameter produces a 400 error, so look for it under the name your SDK uses:

- Java and PHP: `budgetTokens`
- C# and Go: `BudgetTokens`

Adaptive thinking with effort and the removal of prefill apply to these models too.

**If you are moving to Claude Mythos Preview,** treat prefilled responses on the last assistant turn as unavailable.